Every evening a furniture retailer's data engineer has a pile of product descriptions for Claude to rewrite. She wants her Go job to hand over the work as one group and look it up again later by an identifier.

That group is a message batch, and the Anthropic Go SDK (anthropic-sdk-go) handles it under `client.Messages.Batches`. `New` creates the batch from an `anthropic.MessageBatchNewParams` value by sending POST /v1/messages/batches. `Get` retrieves an existing batch: it takes the batch ID as a string plus an `anthropic.MessageBatchGetParams` value and sends GET /v1/messages/batches/{message_batch_id}. Both methods return `(*anthropic.MessageBatch, error)`, so one variable can hold the result of either call.

```go
var params anthropic.MessageBatchNewParams // fill in
batch, err := client.Messages.Batches.New(ctx, params)

// later, with the batch's ID in messageBatchID
batch, err = client.Messages.Batches.Get(ctx, messageBatchID, anthropic.MessageBatchGetParams{})
```